**Q: Stress test signed off. How does translation start in the Claude Code Migration Kit's code-migration skill?**

Anthropic's skill tells Claude to confirm first that `migration/manifest.tsv` exists. That file comes from earlier work: the closing action of prompt 01, run in Step 1, generates it. With the manifest in place, Claude runs `prompts/04-translation-kickoff.md` and uses `scripts/queue_runner.mjs` as the queue. Before the kickoff, Claude also checks the "referee price": if the target language's typecheck is cheap, Step 4 (compile) dissolves into Step 3 (translate), and Claude asks the human to make the needed `settings.json` edit.